Thinking and effort are separate concepts in the Claude API. Thinking is the work that Claude does before it answers. Effort sets how many tokens Claude spends on the whole response, which includes how often and how deeply it thinks. The value `adaptive` names a thinking type and is not an effort level, while `high` is an example of an effort level.